Priya maintains a .NET service that summarizes freight invoices with Claude through AWS. Her dependency bot has opened a pull request that moves the Anthropic.Aws package from 0.7.0 to 1.0.0. She normally merges such updates without a second look, and she wonders whether this one can go straight in.

She should review it first. Anthropic.Aws is the AWS package of the Anthropic C# SDK, and its version 1.0.0, released on 2026-10-21, added support for the new API version 2026-10-21. The release listed that addition both as a feature and under breaking changes, the label for changes that can affect existing code. If Priya's service needs API version 2026-10-21, then 1.0.0 is the Anthropic.Aws release that introduced support for it. She runs her invoice tests against the upgraded package before merging.